A Message Batch has two clocks: one for processing and one for result availability. A Message Batch is a set of Messages API requests that Claude's Message Batches API handles asynchronously. Processing typically finishes within 1 hour and never runs longer than 24 hours. The results can be fetched for 29 days, and that period starts when the batch is created, not when processing finishes.